A real-estate CRM vendor notices that a customer it vetted and found qualifying has no status in Anthropic's safeguards program. A check confirms that nobody ever recorded the customer's eligibility. One developer proposes a shortcut: flag the profile that covers the entire CRM app and be done.

Claude Platform rules that shortcut out. When the Enterprise Frontier Safeguards (EFS) status, `programs.efs`, is empty, the customer has no mark, and the platform found them eligible, the fix is to create and mark that customer's user profile. A user profile for the whole application must not be marked.

Afterwards the vendor reads the status again, retrieving the individual profile without any beta whose name starts with `user-profiles-`. If `programs.efs` is still `null` for a marked customer, the vendor asks its Anthropic account team.